JPEG, PNG, GIF and WebP are the formats to aim for when a Model Context Protocol (MCP) tool returns pictures to the Claude Messages API, since other formats can be left out. Format alone is no guarantee, as animation, very small or excessive size, and too high a count can also lead to a `text` block in the image's place. One tool outcome always does: a reported error. All of this describes image handling in the beta MCP connector under `mcp-client-2026-11-21`.